Working out what a member's choice covered, after they saw the statement about moving Claude Design projects to claude.ai artifacts at a HIPAA organization, depends on two optional fields. If a single project was moved, its ID sits in `design_project_id`; in other cases that field is absent. If the member started or joined a migration, an ID like "dsmg_01HX..." sits in `design_systems_migration_id`. That ID matches the migration's `design_systems_migration_started` activity, unless the migration never began, in which case no such activity exists. The Compliance API (`GET /v1/compliance/activities`) reports both fields on `design_project_statement_accepted`.